**Q: I pasted our Anthropic organization ID, `org_` prefix included, into the AWS KMS key policy. Why does verification in the Claude Console still fail?**

The prefix is the problem. For customer-managed encryption keys (CMEK) on AWS KMS, the key policy's `org_uuid` condition has to list your Anthropic organization ID as the bare UUID, with `org_` left off.

While you're editing the policy, check a second cause of failed verification: a missing workspace. A `compartment_uuid` condition must list the compartment ID of each workspace that the key is attached to. Leaving one of those workspaces out of the condition makes verification fail even when the organization ID is correct.